After switching a Claude app to a new model, a team may see the eval score move and wonder whether the shift is real or random variation. The score by itself cannot answer that. To help separate signal from noise, the eval runner reports a confidence interval next to the headline score on the summary line it prints.